An MCP app widget instance, meaning the iframe a host mounts to show a tool's interactive UI in chat, stays in the transcript after it renders. According to the `build-mcp-app` skill in Anthropic's `mcp-server-dev` plugin, the next call to the same tool does not reuse that iframe but mounts another one alongside it. No explicit "submit and close" step exists. Each instance is long-lived, and none is reused across calls.